# Two kinds of writing space compared: `workspace` blocks and empty table cells

Students need room to answer on the worksheets made by the `k12-lesson-differentiation` skill (anthropics/k12-teacher-skills). The worksheets are defined in `differentiation.json`, and on the Word path its renderer offers two ways to leave that room.

| | `workspace` block | Empty cells in a `table` block |
|---|---|---|
| Typical place | After a task or another prompt students answer | In "complete the table" tasks and row-and-column organizers |
| Rendering | Open whitespace; K–5 prose answers get ruled lines, and math space stays open for drawing | A row of empty strings becomes ruled writing space |
| Automatic sizing | By grade, with much more room for lower grades | A grade-banded minimum height |
| Manual field | `height_pt` | `empty_row_height_pt` |
| Guidance | Only when the default is not enough: 130–150 for full written explanations and exit tickets, 90–110 for short extension questions | Not below about 70pt for prose rows |

The `workspace` placement rule covers the tier documents generally. Each task is pulled from its own key in the `shared` block, one at a time so that scaffolds stay with their task, and a `workspace` comes next. So does one after the exit ticket, Reflect, If you finish early and a tier-only extension.

```json
[
  {"type": "from_shared", "key": "t1", "label": "1"},
  {"type": "workspace", "size": "med"}
]
```

The first block renders Task 1 as a numbered item.

A grid has to be a real `table` block with `headers` and `rows`, as do data tables. A grid imitated inside a `text` field with markdown pipe rows, box-drawing characters, ASCII art or glyphs like ■ and □ prints exactly as typed and fails print-safety.